Every night, a regression suite has Claude click through an installer wizard with nobody watching. The test screens are full of imperative text, and the developer is concerned about a safety check that asks whether an on-screen instruction came from a person, when no person is there to answer.

That check comes from the prompt injection classifiers of the computer use tool. They scan tool output such as screenshots and, on a potential injection, steer the model to verify where the instruction came from. This protection isn't ideal for every use case, and one without a human in the loop is an example. To opt out and turn it off, contact Anthropic support at https://support.claude.com/en/. Precautions remain important even with the classifiers on, including a dedicated virtual machine or container with minimal privileges and a domain allowlist.